Some Claude Code sessions carry limits, such as certain launch flags or session-only deny rules, that can't be handed to a new process. A renderer switch with `/tui` restarts the process, so Claude Code declines it in such a session and leaves everything unchanged. To learn which limit blocked the switch, read the parenthesized part of the message, for example `(permission rules set for this session only)`. The message starts with `Cannot switch renderers in this session`.